A game studio's IT lead, Tomasz, has never restricted Claude Code plugins. He wants to know where the code running inside his artists' and programmers' sessions could be coming from.

That code is a mod, a plugin that runs inside Claude Code with the installing user's permissions. What a user can load as a mod depends on the organization's plugin controls. With none in place, as at Tomasz's studio, a user can load a mod from any marketplace, a mod from any directory passed with `--plugin-dir`, or a mod that Claude writes during a session.

Two more routes exist whether he has no controls, a marketplace allowlist, or an allowlist plus `disableSideloadFlags`. Users can load a mod in a plugin synced from claude.ai. They can also load one in a skills-directory plugin, unless the marketplace allowlist leaves out `skills-dir`.